**What's the Python call to set an existing Managed Agents session's budget to five dollars?**

For a session that already has a budget, Claude Managed Agents (beta) lets you change it through `client.beta.sessions.update` in the Python SDK:

```python
updated_session = client.beta.sessions.update(
    session.id,
    budget={
        "type": "limit",
        "max_list_cost": {"amount": "500", "currency": "USD"},
    },
)
print(updated_session.budget.max_list_cost.amount)  # 500
```

The `amount` is a string holding a whole number of US cents, which makes `"500"` equal to $5. Writing `"5"` would mean five cents, and decimal forms such as `"25.00"` are rejected. The returned session echoes the cap, so `updated_session.budget.max_list_cost.amount` reads `500`. The update succeeds only if the new cap is strictly greater than the list cost the session has already consumed.